**`prompt_cache` in the Claude Code status line JSON**

`prompt_cache` gives a Claude Code status line script the prompt cache statistics of the session's main conversation. It requires Claude Code v2.1.251 or later and is absent until that conversation has received its first API response. Its fields are `warm`, `caching_observed`, `ttl` (for example `"1h"`), `expires_at`, `requests`, `misses`, `expected_rebuilds`, `hit_ratio`, `cache_write_tokens`, `miss_recache_tokens`, `last_miss_at`, `last_miss_cause`, `miss_causes` and `recache_tokens_if_cold`.

```bash
jq -r '.prompt_cache.hit_ratio // empty'
```